**MCP tools available from the first message in Claude Code**

Tools from a remote MCP (Model Context Protocol) server can be ready for your very first message, with the connection itself made on first use. This happens when Claude Code v2.1.221 or later loads a tool list stored during an earlier session, and it applies to HTTP or SSE servers you have used previously. The store is called the discovery cache. In the `/mcp` panel and the `/plugin` manager, such a server is labeled with a line like `cached 2h ago · connects on first use · 5 tools`, known as the `cached` status.